Leila, a volunteer on an open-source mapping project, is preparing a commit when she sees her rule files listed among the changes. One of those rules has also outlived its purpose, and she wants it to stop firing.

The help for the hookify plugin (anthropics/claude-plugins-official) addresses both points. Rules are kept in `.claude/hookify.*.local.md`, and these files should be git-ignored, so Leila adds them to `.gitignore` if they aren't ignored already.

To disable a rule she has two options. She can delete the file, or she can keep it and set `enabled: false` in its frontmatter:

```markdown
---
name: warn-console-log
enabled: false
event: file
pattern: console\.log\(
---

Console.log detected. Remember to remove debug logging before committing.
```

The `enabled` field takes true or false, so setting it back to `true` activates the rule again.